Timetable files for a transit app come in two sizes: a regional archive that takes a long time, and route sheets that arrive before the click even returns. The app's browsing agent re-announces the slow one on every step and sends both a start and a finish for the fast ones.

Both habits conflict with how the browser use tool (`browser_toolset_20260801`) models downloads. The `state_changes` array in a `browser_state` block lists events. It isn't an inventory of transfers in progress, so each event goes out exactly once. Report the archive's `download_started` on the triggering call, say nothing about it on intermediate results, and report `download_completed` when it finishes.

A single block also allows at most one entry per `download_id`, the identifier you assign. For a route sheet that begins and ends within one call, send `download_completed` alone.